Over-calling is the hidden cost of pushing an Opus executor toward its advisor model without evidence of a problem. In Anthropic's testing of the Claude API's beta advisor tool, tasks that could begin with no planning drew unnecessary consults. That offset a gain of about 7 to 10 percentage points on tasks where Opus had been calling too little, leaving the net effect on a mixed workload roughly flat. The tested text was a close variant of the Opus checkpoint block, which should stay out of default system prompts for that reason.